**Q: I'm new to the Claude Cookbooks and found two Agent SDK recipes that both seem to review code: "Build a Scheduled Repository Reviewer" and "Unblocking code review with the Claude Agent SDK". How are they different?**

They are counterparts, and they differ in the number of agents, what gets reviewed and whether fixes are written. In "Build a Scheduled Repository Reviewer", a single read-only agent reviews a whole repository on a schedule. Its tools are restricted to `Read`, `Glob` and `Grep`, which leaves it no write tool. In "Unblocking code review with the Claude Agent SDK", a team of agents reviews each pull request and also writes fixes: one finds bugs, a fresh one proves each with a failing test, and a patcher repairs the proven ones.